# A `skillOverrides` example with two skills

`skillOverrides` is the Claude Code setting that controls skill visibility, with one entry per skill name. This configuration changes two skills:

```json
{
  "skillOverrides": {
    "legacy-context": "name-only",
    "deploy": "off"
  }
}
```

The first entry collapses `legacy-context` to its name, so Claude sees no description for it. The second entry turns `deploy` off entirely, hiding it from Claude and from the `/` menu.